**Subtracting or adding: two ways to narrow the built-in toolset**

In Claude Managed Agents (beta), the built-in toolset `agent_toolset_20260401` can be narrowed from either end. Two fields do the work: `default_config` holds the settings that every tool in the set starts from, and `configs` holds per-tool entries, which win over the baseline.

*Subtracting* suits an agent that needs most of the set. Leave the defaults alone and switch off the unwanted tools. This entry removes both web tools and keeps the shell and file tools:

```json
{
  "type": "agent_toolset_20260401",
  "configs": [
    { "name": "web_fetch", "enabled": false },
    { "name": "web_search", "enabled": false }
  ]
}
```

The Terraform provider expresses the same thing in the `tools` argument of an `anthropic_beta_agent` resource, where each tool's name becomes a key:

```hcl
tools = [
  {
    agent_toolset_20260401 = {
      configs = [
        { web_fetch = { enabled = false } },
        { web_search = { enabled = false } },
      ]
    }
  },
]
```

*Adding* suits an agent that needs a short list. Setting `default_config.enabled` to `false` starts with every tool off, and each entry with `"enabled": true` admits one tool:

```json
{
  "type": "agent_toolset_20260401",
  "default_config": { "enabled": false },
  "configs": [
    { "name": "bash", "enabled": true },
    { "name": "read", "enabled": true },
    { "name": "write", "enabled": true }
  ]
}
```

The result is an allowlist, and it works because of the precedence rule: the baseline disables `bash`, the `bash` entry enables it, and the entry overrides the baseline. Tools with no entry, such as `edit` and `grep`, remain off.